On a ski resort's trail-report generator, the developer measures elapsed seconds around every Claude call to guess whether a failure was slowness or a dead link to the mountain office.

No stopwatch is needed with the Anthropic Python SDK. A timed-out request raises `APITimeoutError`, a subclass of `APIConnectionError`, the class used when the SDK can't reach the Claude API. Because it is a subclass, a handler for `APIConnectionError` also catches timeouts, so the timeout clause goes first when the two need different treatment. For the underlying exception behind an `APIConnectionError`, read its `__cause__`.

```python
import anthropic

client = anthropic.Anthropic()
try:
    client.messages.create(
        max_tokens=1024,
        messages=[{"role": "user", "content": "Summarize today's trail status."}],
        model="claude-opus-5-6",
    )
except anthropic.APITimeoutError:
    print("timed out")
except anthropic.APIConnectionError as err:
    print(err.__cause__)
```